`created_by` on a plugin or plugin version names the API key that created it through the Claude Enterprise Plugins API. The value is an `api_actor` carrying the key's `apikey_` ID, and it is the same actor that the Compliance API Activity Feed attaches to that key's writes. Git synchronization is attributed differently on the feed: events for versions it stores belong to a `system_actor`.